**Postmortems and accessibility audits in Cowork**

An engineer who needs a standup summary, a deploy checklist, a postmortem draft, or help coordinating incident response can turn to the Engineering plugin in Anthropic's Cowork. A designer's needs are different: an accessibility audit, UX copy, a framework for critique, or a structured plan for user research. Those four tasks are what Cowork's Design plugin was built to handle.